`high`, `xhigh` and `max` make up the upper range of the effort parameter, Claude Platform's control for token spending. At `high`, Claude spends as many tokens as the task needs for excellent results, which suits complex reasoning, difficult coding problems and agentic tasks. `xhigh` extends capability for long-running agentic and coding tasks of over 30 minutes with token budgets in the millions. `max` has no constraint besides the output token limit and serves the deepest possible reasoning and most thorough analysis. This is general guidance; `xhigh` and `max` are not on every model, and model-specific recommendations come first.